**Q: I'm running the openshell-policy example from anthropics/claude-quickstarts and one kind of agent has network access it shouldn't have anymore. How do I take it away?**

Make two edits in that agent's profile, the directory under `policy/profiles/` describing one kind of agent. Delete the rule from the profile's `policy.yaml`, which holds its starting grants, and add the rule's destination to `revoked.txt` beside it, written as one `host:port` per line. Both files live in git, so the revocation is an ordinary commit. The change does not reach NVIDIA OpenShell sandboxes that already hold the rule. They keep it until they are replaced, so stop those sessions too. The reference is at `managed-agents/self-hosted-sandboxes/openshell-policy`.